A token exchange with the Claude API can fail with an opaque `401` `authentication_error` whose message is `Authentication failed`; the deny reason appears on the authentication history page in the Claude Console. Failures like this belong to Workload Identity Federation (WIF), which applies validation rules of its own and has its own set of errors. Configuring WIF also involves environment variables and profile configuration. All four topics (variables, profiles, validation rules and errors) are specified in the WIF reference.